A research software engineer needs only Claude's final answer from a CI run, out of a log that holds many events. He also wants his script to cope when the closing event is missing.

The PR review script in the README of the Claude Code Base Action (`anthropics/claude-code-base-action`) handles both cases. It parses the execution log, the JSON file named by the `execution_file` output, into `executionLog` and scans it backwards. It prefers the last event with `type === 'result'` and a string `result` field:

```js
for (let i = executionLog.length - 1; i >= 0; i--) {
  const entry = executionLog[i];
  if (entry?.type === 'result' && typeof entry.result === 'string') {
    review = entry.result;
    break;
  }
}
```

If no result event was written, a second backward loop takes the last `assistant` event that has text. It joins the `text` blocks in that event's `message.content` with newlines.